**Design note: departmental usage reviewers on Claude Enterprise**

**Goal.** Each department gets a "group owner" who reviews Claude Enterprise usage and fields the team's questions. This spreads the admin burden and involves someone with business context.

**Group shape.** Groups follow job function and usage pattern, such as Engineering and Sales, instead of regions or org chart boxes. That choice helps reviewers, since a smart report scoped to a functional team yields findings they can act on. The design starts with 4–6 groups, splits only on clearly diverging usage, and avoids going past 8–10.

**Permissions.** Group owners do not need to be Owners or Admins. An admin creates a custom role with the Analytics (Can view) admin permission, optionally adds Billing (Can view) so reviewers can see the Usage page, and assigns the role to a small usage reviewers group.

**Constraints.** Admin permissions apply only to members whose role is set to Custom. Analytics view access covers the whole organization and cannot be assumed to stop at the reviewer's own group. Where an owner should see just their team, the admin lets them run smart reports scoped to their groups.

**Review routine.** Group consumption is reviewed weekly during initial rollout and monthly afterward. A group that consistently nears its limit, visible as Time at limit on the Usage page, is investigated before any increase, using a group-scoped smart report or a short survey. The outcome may be a lower effort cap, clearer model guidance, or a higher limit when the work proves high-value.